# Briefing: reading a binder-gauntlet validation dossier

**Context.** The binder-gauntlet skill, from Anthropic's anthropics/life-sciences repository, produces a validation dossier for de novo designed protein binders. Its description calls for using it when a user asks for such a dossier, for controls or for a specificity panel, or wants to know which designs should go to the lab. Requests worded "run the gauntlet on these", "validate these binder designs", "sequence liabilities" or "check developability" are listed triggers too.

**Gaps are declared.** One of the skill's principles reads "Not run ≠ passed." A check that was skipped appears in the dossier as not checked, together with the reason it was skipped.

**Rejected designs are shown.** Another principle is "Reject in the open." Candidates dropped on the gauntlet's evidence are part of the deliverable, and each carries its reason. The record begins in the first round as a running "set aside, and why" log, which becomes topic 8 of the dossier.

**Many values carry no pass or fail.** The skill gives a pass/fail result only where the literature supplies a threshold, and `references/thresholds.md` records where every pass mark comes from. For developability, the skill's position is that miniproteins have no validated computational gauntlet and that antibody rules such as TAP do not transfer to them. Readers should expect descriptors, compared with reference proteins where those are available, and no invented cut-offs.

**The dossier's role.** The skill describes the dossier as the record of how the checks steered the design, not as the goal. Its layout comes from `references/dossier-template.md`, and `references/honest-limits.md` holds the sentences to use.